The Claude API's tool use system prompt, added automatically when a request provides at least one tool, has these sizes on Claude 4 through 4.6 models. The count depends on `tool_choice`:

| Models | `auto` or `none` | `any` or `tool` |
| --- | --- | --- |
| Claude Opus 4.6, Claude Sonnet 4.6 | 497 tokens | 589 tokens |
| Claude Opus 4.5, Claude Sonnet 4.5, Claude Haiku 4.5 | 496 tokens | 588 tokens |
| Claude Opus 4.1, Claude Opus 4, Claude Sonnet 4 | 313 tokens | 315 tokens |